**Using a plugin without its MCP server definitions (TypeScript Agent SDK)**

An application that manages a plugin's MCP connections itself may still want everything else the plugin offers. The TypeScript Agent SDK can bring in the commands, agents, hooks and skills while leaving two things unread: the plugin's `.mcp.json` file and the `mcpServers` in its manifest. The switch is `skipMcpDiscovery`, set to `true` on that plugin's `SdkPluginConfig` entry:

```typescript
{ type: "local", path: "/absolute/path/to/plugin", skipMcpDiscovery: true }
```